# Design note: storing environment lifecycle events from the Compliance API

This note covers a table fed from `GET /v1/compliance/activities`, the Compliance API endpoint on Claude Platform that lists activity for a tenant.

**Key.** The feed reports environment lifecycle events that include `environment_created`, `environment_updated`, `environment_archived` and `environment_deleted`. Each one identifies its environment with a tagged `environment_id`, so that column links the rows into one history.

**Configuration column.** The `config` column must be nullable, because only some events carry a configuration summary. On `environment_created`, `config` summarizes the configuration the environment was created with. On `environment_deleted`, it summarizes the configuration the environment had when it was deleted. An `environment_archived` event has no `config` field.

**Hosting type.** A `config` object takes one of three types, and the names differ from those in other products:

| `config.type` | What it is | Name elsewhere |
|---|---|---|
| `anthropic_cloud` | Hosted by Anthropic | Type `cloud` in the Claude API, a cloud environment in Claude Code |
| `byoc` | Self-hosted on the customer's own infrastructure | Type `self_hosted` in the Claude API |
| `bridge` | Represents a machine the customer runs, such as a laptop | |

**Detail columns.** Settings are summarized only for `anthropic_cloud`: the networking mode, the size of the host allowlist, the size and SHA-256 digest of the init script, and the counts of environment variables and packages. The `byoc` and `bridge` objects list only `type`, so their detail columns stay empty.

**Networking values.** The `networking_type` column accepts five values: `"limited"`, `"unrestricted"`, `"unspecified"`, `"custom_only"` and `"package_managers_and_custom"`. Older records may use the last two, which are earlier forms of `limited`. The table keeps the raw value, and reports group those two under `limited`.